**Phase 6 (Quality Review) of `/feature-dev`**

Phase 6, Quality Review, is the stage of the Feature Development Plugin's `/feature-dev` workflow that aims to ensure code is simple, DRY (don't repeat yourself), elegant and functionally correct. It launches 3 `code-reviewer` agents in parallel, each with its own focus:

- **Simplicity/DRY/Elegance** covers code quality and maintainability.
- **Bugs/Correctness** covers functional correctness and logic errors.
- **Conventions/Abstractions** covers project standards and patterns.

The plugin is one of Anthropic's own, kept in the claude-plugins-official repository.